Who on the legal team should get what? Helen, who runs legal operations at a logistics company, is sketching how a regulation-tracking tool would fit her department before she rolls it out.

The `regulatory-legal` plugin in Anthropic's claude-for-legal repository names three roles, each with its own workflows. Compliance or regulatory counsel do the hands-on work: maintaining the watchlist of regulators, triaging gaps between new regulations and company policy, and coordinating policy updates. Privacy or product counsel receive filtered alerts relevant to their area. The GC (general counsel) is the escalation recipient for material gaps that carry deadlines.

Helen can map her staff onto that split. Her regulatory lawyer operates the plugin, the product lawyer sees alerts for his area, and the GC hears about material gaps with a deadline attached.